**Maximum flexibility is not the recommended setup**

Opening every tool to every kind of call can look like the safe choice when adopting programmatic tool calling on the Claude API, where Claude's scripts call tools under `code_execution_20260120` or later. A supported model such as `claude-sonnet-5-6` gets clearer direction when each tool has just one route, direct or from code. Both routes remain permitted on one tool through `["direct", "code_execution_20260120"]`. The advised practice is to pick `["direct"]` or `["code_execution_20260120"]` as that tool's `allowed_callers` value.